**`--no-agent-proxy-session-tokens` with an orchestrator**

When Claude Code self-hosted runners are started through an orchestrator and its `spawn-runner` hook, the `--no-agent-proxy-session-tokens` flag goes on the orchestrator. The hook must then set the matching variable on each runner it starts:

```bash
SELF_HOSTED_RUNNER_NO_AGENT_PROXY_SESSION_TOKENS=1
```

Together these make the runners register directly with Anthropic rather than through the self-hosted Agent Proxy. Reopen the runners' direct access to the Anthropic API before making either change; while it is open, sessions can reach the API without the proxy.